A compaction counter, kept in client code, pairs with `pause_after_compaction` to cap total token use on the Claude Messages API. The option belongs to threshold compaction (beta `compact-2026-01-12`, edit `compact_20260112`) and pauses the API after it generates a summary of older context. At every pause, the client checks its count to estimate cumulative usage. Once the budget is reached, it can conclude the task gracefully. The pattern suits long tasks with many tool-use iterations, where consumption can grow significantly, and the figure it produces is an estimate.